**Q: Does the Anthropic Python SDK have anything for MCP, or do I hand-translate MCP objects into API shapes?**

It has helpers for this. The module `anthropic.lib.tools.mcp` converts Model Context Protocol (MCP) types to Anthropic API types, which cuts the boilerplate when you work with an MCP server's tools, prompts and resources. It includes `async_mcp_tool` and `mcp_tool` for tools, `mcp_message` for prompt messages, and `mcp_resource_to_content` for resources used as message content.

The helpers require the `mcp` extra and Python 3.10+:

```
pip install anthropic[mcp]
```

After that you import what you need, for example `from anthropic.lib.tools.mcp import async_mcp_tool`.